Admin API resources on Claude Platform fall into these groups:

- Organization members and their roles
- Organization invites
- Workspaces and their members
- API keys
- Service accounts, federation issuers and federation rules

The Admin API is the programmatic interface for administering an organization. The final group has a credential restriction: its endpoints accept only an access token with the `org:admin` scope. A Console Admin API key, a personal key or a service account key doesn't work for those three resource types.